**A manual test plan for a client with client-side fallback middleware**

This plan exercises client-side fallback, the beta Claude Platform feature in which SDK middleware retries a refused request on a list of models chosen by the developer. Tests 1 to 3 need a prompt that your first model refuses.

**Instrumentation.** Register a logging middleware after the fallback middleware. In that position it sees every request, so each attempt can be recorded. On every response, also note `model` and the `fallback` blocks, which tell you which models ran.

**Test 1: namespace.** Send the prompt through a beta Messages method such as `client.beta.messages.create`, then through a method outside the beta namespace. Only the first call is eligible for a retry. The second passes through the middleware untouched.

**Test 2: empty list.** Configure the middleware with no fallback models and repeat the beta call. Expect no retry, since an empty list switches the middleware off.

**Test 3: conversation memory.** Run a multi-turn conversation twice. In the first run, attach one and the same state object to all requests. That object is the record of which model answered. In the second run, omit it, and expect each turn to be sent to the first model again.

**Test 4: conflicting options.** Add the `fallbacks` parameter to a request on this client. The parameter duplicates the middleware's job, so the SDK should raise an error saying that `fallbacks` isn't supported with the middleware. That error comes before the request is sent.

**Test 5: credit.** After a non-streaming retry, read `usage.fallback_credit` to confirm whether the credit applied.